**Finance wants every line item for our Claude Opus 4.5 usage. What are all the rates, and is there any discount?**

Here is the rate card for Claude Opus 4.5, where MTok means one million tokens:

| Item | Price |
| :-- | :-- |
| Input | $5 / MTok |
| Output | $25 / MTok |
| 5-minute cache write | $6.25 / MTok |
| 1-hour cache write | $10 / MTok |
| Cache read | $0.50 / MTok |

The last three rows are prompt caching charges, and the read rate is specific to this model because cache read prices differ by model. The discount comes from the Batch API, which takes 50% off both input and output, bringing them to $2.50 and $12.50 per MTok. Tell finance too that Claude Opus 4.5 is deprecated and retires on January 22, 2027.